Citations, source review and auditability are the three stated reasons for the links that accompany answers from one legal plugin on the Claude marketplace. In the exchange that its listing describes, Claude sends a question, and what comes back is a grounded answer in text form together with those links. Both the question and the links go to Legora, and the plugin that provides this is also named Legora.